**Finding where an Agent Skill earns its value**

To learn which parts of an Agent Skill are doing real work, look for checks whose outcome flips when the skill is present. Line up the graded with-skill runs against the no-skill baseline and pick out every verifiable statement about the output that is FAIL in the baseline and PASS once the skill is used. Those are the assertions that pass with the skill but fail without it. For each, work out which instruction or script was responsible for the improvement.